**Q: So I block out time each week to step back from my experiments, and then I just sit there staring at my notebook. Does Anthropic's bio-research plugin say what to do during that time?**

It does. The plugin's Decision Tree Navigation skill calls that session a Level 2 (strategic) evaluation and gives a six-step weekly protocol:

1. Clear your head with a walk, coffee or a change of scene.
2. Review what happened this week.
3. Ask: What did we learn?
4. Ask: What should happen next?
5. Update the decision tree, your map of the project's branch points.
6. Plan next week's Level 1 work, the hands-on experiments, coding and analysis.

The session therefore ends by handing a plan back to Level 1.